How long does it take before a login handed over by another department is accepted or turned down? A hotel group's internal tools team has been timing this by hand, using email threads, for the systems that Claude reaches from Slack.

Claude Tag lets a person submit a credential for approval through a setup link in claude.ai, and the Activity Feed has an event for each step:

* Submission records `ccr_agent_proxy_provisioning_link_submitted`.
* Approval records `ccr_agent_proxy_provisioning_link_enabled`.
* Rejection records `ccr_agent_proxy_provisioning_credential_rejected`.

The team can query the feed for those three names in place of the email threads. Note the naming: approval ends in `link_enabled`, and rejection uses `credential_rejected` rather than a `link_` name. The feed records changes only while the Compliance API is on for the organization. The Claude Tag API is in beta and available to Claude Enterprise organizations only.